Staff at a craft brewery ask Claude to write label text, and the brewery's developer has prepared careful house rules for exactly that. Claude answers without them, so staff have taken to typing "use our rules" in each request. The rules are summarized in two words: "Writing helper."

The fix lies in the metadata of the Agent Skill, the Claude Platform package of a `SKILL.md` and optional extra files. At startup, only each Skill's `name` and `description` are pre-loaded, and Claude uses those two fields when determining whether to trigger the Skill for the current task. That makes them particularly critical. They should clearly describe two things: what the Skill does and when it should be used.

A stronger `description` for the brewery covers both: "Writes beer label text in the brewery's house style. Use when someone asks for label copy for a new or seasonal beer."